**Can I leave idle cleanup on if I'm only redeploying the old release?**

*We run self-hosted Claude Managed Agents. I assumed disabling idle cleanup was a restore-only step. We plan a plain redeploy, so I can skip it, right?*

No. Disable idle cleanup, which deletes the `/workspace` files of sessions that have been idle for a set time, on every rollback. A redeploy can end in a restore: the old release may refuse the migrated database, and then restoring your backup is the remaining path. After any restore, cleanup can delete files that you still need.

Make the change in two places, the old release's files and the new release's files. With both edited, cleanup remains off no matter which release you end up starting.